Each file of a Terraform-managed Claude skill needs a location inside the skill and one origin for its data. The data is either written in the configuration as UTF-8 text or uploaded from a file on disk, never both and never neither. In the Anthropic Terraform provider's `anthropic_beta_skill` resource, these are attributes of the `file` block: the required `path` sets the location (for example `"my-skill/SKILL.md"`), `content` carries inline text, and `source` names the file to upload.

```terraform
file {
  path   = "my-skill/template.xlsx"
  source = "${path.module}/files/template.xlsx"
}
```